**Q: We summarize a long list of article links every night. Can requests in the Message Batches API have Claude pull the pages itself, and is fetching priced differently in a batch?**

They can. The web fetch tool, which lets Claude retrieve the full content of webpages and PDF documents, may be included in requests sent through the Message Batches API.

As for price, web fetch tool calls in a batch are priced the same as web fetch calls in regular Messages API requests. On the Claude API the tool has no additional charge of its own, and you pay token costs for the fetched content that becomes part of the conversation context. Put each article link in a user message, since web fetch only retrieves URLs that appeared earlier in the conversation.